# QA plan: which Linked billing actions should produce a customer email

Run these cases against an app that uses Linked billing, the Claude Platform OAuth beta feature that bills Claude API requests to a customer's own Claude organization. "Code exchange" means our back end exchanging the code that follows the customer's approval. The inbox to watch belongs to an Admin or Billing member of the customer organization.

| # | Action | Expected email | Still linked? |
| --- | --- | --- | --- |
| 1 | Approve, then exchange the code | Yes, with a link to the customer's Linked platforms page | Yes |
| 2 | Approve, but never exchange the code | No | Not checked |
| 3 | Approve again while linked | No | Yes |
| 4 | Approve again with other scopes | No | Yes, through a new connection that replaces the old one |
| 5 | Reuse a refresh token more than 30 seconds after first use | No | No |
| 6 | Have an Admin of our organization unlink the customer in the Console | No | No |
| 7 | Remove the approving test user from **Test users** | No | No |
| 8 | Delete the app | No | No, for every customer at once |

Run case 8 last, and only on a disposable app.

**Reading the results.** A missing message in case 1 doesn't prove a bug in our code. Anthropic gives no guarantee that an email is sent or delivered, and certain organizations receive no emails at all, so no automated test should pass or fail on an inbox.

**What our product must show.** After case 1, the customer sees our own confirmation that they're linked. After case 6, and any other time we unlink them, they get a notice from us.